**Q: If I give `/campaign-plan` a budget, how does it carve it up? And does the brief say anything about what might go wrong?**

A: When a budget is provided, the campaign-plan skill in Anthropic's Marketing plugin breaks it down by channel or activity and separates production costs from distribution costs. It also recommends a contingency, typically 10-15%.

Possible problems get their own section, Risks and Mitigations. It lists 2-3 potential risks, such as timeline, audience mismatch, or channel underperformance, and gives a mitigation strategy for each one. The brief then closes with Next Steps, which covers the immediate action items to kick off the campaign, the stakeholder approvals needed, and the key decision points.